Inside a tabletop-game companion app that writes quest text with the Claude API, the failure handler is full of bare numbers: 400, 401, 429, 529. A new contributor keeps asking what each one means, and the maintainer has started adding a comment beside every comparison.

The Claude API already names its errors, and the SDKs surface that name. Every subclass of `APIStatusError`, the Python base class for non-2xx responses, has a `.type` property returning the API's error type string. Values include `"invalid_request_error"`, `"authentication_error"`, `"rate_limit_error"` and `"overloaded_error"`, matching 400, 401, 429 and 529. Code can therefore sort failures by a readable name instead of an HTTP status code. In Python:

```python
try:
    msg = client.messages.create(...)
except anthropic.APIStatusError as e:
    if e.type == "authentication_error":
        ...  # invalid or missing API key; retrying won't help
```

The spelling varies by language: Java uses `.errorType()` and Go uses `.Type()`.